# Exercise: what may a client read, and what must it return, on Claude Fable 5.2?

**Setup.** A Python research assistant began a tool-use conversation on Claude Opus 4.8 with thinking requested. Midway through, the team points it at `claude-fable-5-2`. The assistant also uses the advisor tool, a beta feature in which the main model (the executor) consults a second model. Answer the four questions, and then compare.

**1. Is the reasoning from the Claude Opus 4.8 turns lost?**
No. Claude Fable 5.2 reads thinking blocks produced in earlier Claude Opus 4.8 turns, so the conversation keeps that reasoning.

**2. A response has an empty `thinking` block and a tool call. Can the loop drop the empty block?**
It should not. In a Claude Fable 5.2 tool-use loop, all `thinking` blocks go back unchanged alongside the tool results, empty ones included.

**3. Fix this line:** `answer = response.content[0].text`
Claude Fable 5.2 can place `thinking` blocks ahead of `text` blocks, so position 0 is unreliable. Filter on `type`:

```python
answer = "".join(b.text for b in response.content if b.type == "text")
```

Anything that parses the `thinking` field should handle it only as text for display. To get readable summaries there, set `thinking.display` to `"summarized"`.

**4. A side panel printed the advisor's advice. Will it still work?**
It won't. The panel relied on a plaintext advisor such as Claude Opus 4.8, which a Claude Opus 4.8 executor allowed. With Claude Fable 5.2 as executor, the advisor must be Claude Fable 5.2 or Claude Mythos 5.2, and the advice arrives encrypted in an `advisor_redacted_result` block. Remove the code that reads it.